# Building a prompt in the Claude Code VS Code extension

The chat panel of the Claude Code VS Code extension has a prompt box where you write requests to Claude. Four commands help fill it from different starting points: a source file, a notebook, a merge conflict, or your voice.

**From a source file.** Insert @-Mention Reference places a reference to the file you have open, together with your selection, into the prompt. Press `Option+K` on Mac or `Alt+K` on Windows and Linux. The editor must have focus when you use it.

**From a notebook.** Add Cell to Chat brings three things into the prompt box: the notebook cell, the text output or error it produced, and an @-mention of the notebook. It has no keyboard shortcut and needs extension v2.1.331 or later.

**From a merge conflict.** Resolve Merge Conflicts, also available from v2.1.331, puts a request to resolve the conflict in the prompt box. Its button appears in two places: the **Editor Toolbar** of a conflicted file, and **Merge Changes** in Source Control.

**From speech.** The command `claude-vscode.toggleDictation` starts voice dictation, and running it again stops it. Its shortcut is `Cmd+D` on Mac and `Ctrl+D` on Windows and Linux. Most of the extension's commands can be run by opening the Command Palette and typing "Claude Code", but this one isn't listed there.

The two shortcuts have opposite focus rules. `Option+K` or `Alt+K` needs the editor focused, while the dictation shortcut needs Claude focused. The Focus Input command toggles focus between the editor and Claude, so you can insert a reference from the editor, run Focus Input, and then dictate the rest of the request.